Reconciling live previews once per turn is the wrong granularity for Claude Managed Agents event deltas (beta), because the cycle belongs to each model request. On a turn that completes normally, a request opens with `span.model_request_start`, announces its message with `event_start`, sends `event_delta` fragments, delivers the buffered `agent.message`, and closes with `span.model_request_end`. The connection's other buffered events are interleaved with the preview events. The event that occurs a single time, at the opening of the turn, is `session.status_running`.